**Following one thinking block through a cost-saving router**

Consider a harness on the Claude API that answers hard turns with one Claude model and hands easy turns to a cheaper one. It replays the `thinking` blocks of earlier turns, relying on preserved thinking to keep prior reasoning available. A harness with a fallback for times when the primary model is unavailable is in the same position. In either design, replayed blocks meet two checks that share one response: the model check and the prefix check.

Take a block that Claude Fable 5.1 produced on turn 1.

On turn 2 the router sets `model` to `claude-opus-5` and resends the history untouched. The API begins with the model check: does Claude Opus 5 read blocks produced by Claude Fable 5.1? It does not, so as of 2026-09-03 the block is left out of this call and the response is a 200. The block remains in the client's history.

On turn 3 the router sets `model` back to `claude-fable-5-1`. The model check again comes first, and it passes, because the reader is the producer. Only then does the API run the prefix check, asking whether the conversation before the block is unchanged. It is, and the block is read.

The `model` value changed twice along the way, and neither change counted against the prefix check. That field is not part of the conversation record, so altering it is not an edit, and a switch by itself never fails the prefix check.

The distinction helps with debugging. When a routed conversation does fail the prefix check, the routing decision alone cannot be the cause, and the place to look is code that changed the conversation ahead of the block.